An application that asks Claude one question after another about the same product manual needs that manual in multiple API calls. The Claude API has a component for this situation, which lets the developer upload files and manage them for use across calls. It is reached through two requests on one path:

```http
POST /v1/files
GET /v1/files
```

This component is the Files API.